**Must the chat pause while compaction runs?**

*Users hate waiting. If I kick off a summary in the background, do I need to lock the conversation until it finishes? And can I start trimming old messages in the meantime?*

No lock is needed, but hold off on trimming. While an on-demand compaction request (Claude API beta `compact-2026-09-04`) is in flight, keep taking turns against the full history, and leave everything already sent unedited.

The swap comes later. On the first request after the signed `compaction` block arrives, remove from the front exactly the messages that you sent for summarizing and put the block first. Everything appended since the compaction request stays, thinking included, and keeps verifying. Until that moment, your only change to the history is appending new turns.